**Q: A coworker told me Opus 4.8 gives better results than Opus 4.7 without using noticeably more tokens. Is there anything behind that?**

Yes, with one condition: the comparison was made at default effort. Effort level is the Claude Code setting for how much work Claude does on a request. Lydia Hallie of the Claude Code team reported the finding in her July 7, 2026 article "Choosing a Claude model and effort level in Claude Code," following the launch of Claude Opus 4.8. In Anthropic's testing, Opus 4.8 at its default effort setting produced better results for about the same number of tokens as Claude Opus 4.7 at its own default effort setting on the same task.